Checking the status of a Zoom batch transcription job yields four keys, `job_id`, `state`, `submitted_at` and `summary`, from `GET /aiservices/scribe/jobs/{jobId}`. Listing that job's files is a separate call that accepts `page_size` and `next_page_token` as query parameters and returns `files` and `next_page_token`; its path is `GET /aiservices/scribe/jobs/{jobId}/files`. Both endpoints belong to Zoom AI Services Scribe, as the partner-built Zoom plugin in Anthropic's knowledge-work-plugins repository documents them.